**Any actual demos in the Cursor and Claude Opus 4 webinar, or just talk?**

There are demos. "How Cursor is pioneering new coding frontiers with Claude Opus 4," an on-demand webinar on claude.com, includes live demonstrations of advanced planning and coding carried out in Cursor, an AI code editor, with Claude Opus 4 as the model. Those demonstrations are part of a technical deep dive whose other topics include technical strategies for optimizing performance and best practices on prompt engineering for coding.